# Default MCP tool settings in the `anthropic_beta_agents` data source

The Anthropic Terraform provider, published on the Terraform Registry as `anthropics/anthropic`, manages an Anthropic organization and its Claude Managed Agents resources as code. It is public beta, pre-release software, and Anthropic warns that breaking changes may require updates to a configuration.

The provider's `anthropic_beta_agents` data source returns agents in a read-only list called `items`. Each item has a `tools` list, and `items.tools.mcp_toolset` describes tools that come from an MCP server. That block has three read-only attributes: `mcp_server_name` (String), `configs` (Attributes List) and `default_config` (Attributes).

## What `default_config` holds

The attribute `items.tools.mcp_toolset.default_config` is documented as the "Resolved default configuration for all tools from an MCP server." Two read-only attributes sit inside it. The first, `enabled`, is a Boolean. The second, `permission_policy`, is a nested object described as the permission policy for tool execution.

## What the permission policy holds

One level further down, `items.tools.mcp_toolset.default_config.permission_policy` has three nested attributes, all read-only: `always_allow`, `always_ask` and `auto`. Each of the three has its own nested schema heading in the provider's documentation, and none of those headings lists any field.

The schema paths under the default configuration are therefore these:

```
items.tools.mcp_toolset.default_config.enabled
items.tools.mcp_toolset.default_config.permission_policy
items.tools.mcp_toolset.default_config.permission_policy.always_allow
items.tools.mcp_toolset.default_config.permission_policy.always_ask
items.tools.mcp_toolset.default_config.permission_policy.auto
```

Because all of these attributes are read-only, a configuration reads them from the data source and does not set them there. The arguments that `anthropic_beta_agents` accepts are all optional: `betas`, `created_at_gte`, `created_at_lte`, `include_archived` and `max_items`.